**If a data fetch fails in a connector, isn't returning an empty list the safe default?**

No. The build-connector skill in Anthropic's Small Business plugin (in the knowledge-work-plugins repository) names exactly that as the bad pattern under its "silent failure" gotcha. An empty result looks the same as a real answer, so a connector that has stopped working without saying so produces output that is confidently wrong. The skill's illustration is a morning brief that shows no open work orders. The owner reads it, believes it, and has no sign that the connection broke. Returning an empty result when the fetch fails is the behavior the skill tells Claude to avoid when it builds a connector for a small business owner.